**We sell a Claude coding assistant and a fraud check. Can both serve the same customers under EFS?**

Not necessarily, because they are classified differently. In the coding assistant, people ask for anything and get the code Claude writes. Instructions and output are both open-ended, which makes it a promptable offering. The fraud check limits both: people make a purchase and see "approved" or "declined." That makes it non-promptable.

If you offered Enterprise Frontier Safeguards (EFS) on Claude Platform through both, the classification would decide who each could serve. With EFS, the coding assistant could serve only eligible end customers (your own customers who meet EFS eligibility). The fraud check could serve other end customers as well.